Possible material nonpublic information (MNPI) in expert-call transcripts is something a compliance officer at an investment firm reviews. In the workflow that Anthropic outlines in "The AI investment firm", Claude does the flagging: it marks possible MNPI in the transcripts and leaves the review of those flags to the compliance officer.